A developer spent Friday lowering the per-request spend of a Claude-powered product-description generator, then closed the session. She expects to pick it up on Monday and doesn't want to rely on pasting a reminder of what the work was for.

A hillclimb, the loop of changing an app and rerunning a fixed eval, records its goal in `_state.json`. For her cost goal, the entry looks like this:

```json
"goal": {"target": "cost_usd", "direction": "lower", "hold": ["accuracy"]}
```

Here `target` names the metric to move, `direction` says which way, and `hold` lists the metric kept within noise of the baseline. Recording the goal matters because a resumed session could otherwise silently revert to climbing the quality score. With the entry saved when the goal is agreed, Monday's session continues to lower `cost_usd` while holding `accuracy`.